The final decision on a prior authorization request lands in `waypoints/decision.json`, and the requesting healthcare provider gets a notification letter. Producing both is listed as a 1-2 minute job, shorter than the 3-4 minutes given for the preceding intake stage. The stage responsible is Subskill 2, named Decision & Notification, in the Prior Authorization Review Skill (`prior-auth-review-skill`) from the anthropics/healthcare GitHub repository.